**Settings page or Admin API: choosing how to maintain a Claude Console IP allowlist**

An organization can edit its IP allowlist, the address ranges accepted while the allowlist is on, in two places: the settings page and the beta IP allowlist Admin API. Both act on one list, in the Claude Console and in claude.ai alike, so the choice can be made task by task.

**Turning the allowlist on or off** has one answer. The API can't do it. An admin, an owner or another person who manages the allowlist uses settings.

**Keeping ranges in step with the network** suits the API when a system already manages those networks. If an office gets a new IP address, an enabled allowlist blocks it until it is added, and that system can add it. It can likewise remove ranges that have fallen out of use.

**Auditing the list** also suits the API, and it needs only a read.

Choosing the API in a Claude Console organization raises the question of credentials:

| Credential | Use for reading | Use for replacing |
| --- | --- | --- |
| Access token (`org:admin` scope) | Yes | Yes |
| Console Admin API key | Yes | No, use an access token |
| Personal key | Yes | No, use an access token |
| Service account key | Yes | No, use an access token |

A personal or service account key qualifies when it has no workspace scope and the account linked to it holds the admin role. Someone with an individual Console account has an earlier step to complete, which is setting up an organization.